**Quick style question: my async deploy-check tool returns just "timed out" on errors and "ok" on success. Fine?**

Add what identifies the work to both. In an async tool loop on the Claude Messages API, a slow call is answered with a running result first, and its final result arrives in a later message. The tool's output should repeat which piece of work it describes, in error messages too.

Anthropic's Python example does this with its `run_tests` tool, whose output begins with the package's name. Even the result for a stopped call follows the pattern:

```python
"content": f"{packages[tool_use_id]}: {stopped_text}"
```

`packages` maps each call's `tool_use_id` to its package name. For your tool, start with the environment that was checked, as in `staging: timed out`.